**One small edit, and the rest of the prompt is processed again**

Halfway through the instructions for a museum audio-guide app sits a sentence naming today's featured gallery. Below it are many pages of exhibit notes that never change. The developer expected Claude to reuse those notes between requests, but the reuse stops whenever the featured gallery changes.

Prompt caching in the Claude API explains this. Caching works as a prefix match, where the prefix is the prompt read from its beginning up to a given point. A change anywhere in that prefix invalidates the cache for everything that comes after the change, even text that is itself identical. The exhibit notes follow the edited sentence, so they are lost along with it.

The fix is to reorder the prompt. The exhibit notes go first, followed by a `cache_control` breakpoint (the marker that ends a cached prefix), and the featured-gallery sentence goes after that marker.